# Briefing: pitfalls and good practice for advanced Claude Code hooks

Hooks are checks and scripts that Claude Code runs at events such as PreToolUse. The plugin-dev plugin's hook-development skill (`anthropics/claude-plugins-official`) has an advanced reference, `references/advanced.md`, that names three common mistakes and eight best practices.

**Assuming order.** Suppose one hook saves state and a second hook reads it. The reference marks this design as bad because hooks run in parallel, so it can fail.

**Running too long.** The bad example is a hook that takes 2 minutes, written as `sleep 120`. It will time out and block the workflow.

**Crashing on unexpected input.** This script fails when the file is missing:

```bash
file_path=$(echo "$input" | jq -r '.tool_input.file_path')
cat "$file_path"  # Fails if file doesn't exist
```

The recommended version tests `[ ! -f "$file_path" ]` first. If the file is absent, it sends `{"continue": true, "systemMessage": "File not found, skipping check"}` to stderr and exits 0.

**The eight best practices:**

1. Keep hooks independent, with no reliance on execution order.
2. Set timeouts suited to each hook type.
3. Handle errors gracefully and give clear error messages.
4. Explain advanced patterns in the README.
5. Test thoroughly, including edge cases and failure modes.
6. Monitor performance by tracking hook execution time.
7. Put hook configs under version control.
8. Provide escape hatches so that users can bypass hooks when needed.

The first three practices line up with the three pitfalls: independence with ordering, timeouts with long-running hooks, and graceful handling with uncaught exceptions.